**The PluginVersion object returned by Create Plugin Version**

PluginVersion is the JSON object that the Claude API returns with HTTP 200 when a Create Plugin Version request (`POST /v1/organizations/plugins/{plugin_id}/versions`) succeeds. It describes the stored version through twelve fields: `id`, `components`, `content_scan`, `created_at`, `created_by`, `description`, `display_name`, `manifest_version`, `plugin_id`, `reach`, `release_notes` and `type`. The `type` value is always `"plugin_version"`. To see which version the Plugin serves, read the Plugin back. The Plugins API is for Claude Enterprise organizations only, and is unavailable to Claude Platform (Claude Console) organizations and organizations with HIPAA readiness enabled.